**Asked for 25 rows, received more**

An oversized page of Claude cost data is expected when the query itemizes spend by cost type or token type. Client code shouldn't assume that the row count stays at or below the requested page size in that case. The reason lies in the beta Usage and Cost Analytics API's handling of `GET /v1/organizations/analytics/cost`: the dimensions `cost_type` and `token_type` are exempt from the `limit` parameter.